A person dictating a prompt in Claude for iOS or Android may lose their train of thought or decide not to ask the question after all. The spoken prompt does not have to be sent. Instead of tapping the arrow icon, which submits it to Claude, they can cancel the dictation by tapping the "X" icon.